A code reviewer is asked to approve a public web endpoint that starts containers. Before signing off, she wants to know what it rejects and how much work one request can trigger.

The endpoint is the Cloudflare Worker in `src/index.ts` of the Cloudflare Containers demo in anthropics/claude-quickstarts, which receives Anthropic's session webhooks. It accepts POST requests only and caps the request body at 1 MiB. It checks the webhook's signature before going further.

After those checks, the Worker polls the self-hosted environment's work queue and acks each item, repeating until the queue is empty, with a limit of 25 items at most. It skips any work item whose environment is wrong or whose ID has the wrong shape. Each session it does claim gets its own container.